Users of a home-renovation planner talk with Claude for dozens of turns about tiles, budgets and contractors. Its developer lets the tile-estimating instructions sprawl, reasoning that a file opened only on demand can be any length.

Half of that reasoning is right. In an Agent Skill on Claude Platform, Claude reads `SKILL.md` only when the Skill becomes relevant. After it is loaded, however, every token in it competes for room in the context window. That window is a public good, shared with everything else Claude needs:

* the system prompt
* the conversation history
* the metadata of other Skills
* the actual request

In the planner, a bloated tile Skill competes directly with the long renovation discussion. The developer should keep `SKILL.md` concise even though it is not pre-loaded at startup.